**`/claude-api build-eval`**

`/claude-api build-eval` builds or adapts an eval set, according to the `single-agent-loop` skill in Anthropic's single-agent-loop-kit repository. An eval set is the group of tasks that a system is scored on. The skill moves a router-and-subagents codebase toward one agent loop and measures every change against the same eval before and after. It lists this command among the six that its steps hand off to where they do the job better than the skill's own files.

```
/claude-api build-eval
```